Deep in a review thread on github.com, data engineer Amara replied, "Good catch, @claude steward can you take this one?" An eyes emoji appeared on her reply, but Claude never began working on the pull request.

Amara was trying to start PR Steward, a Claude Code feature for GitHub pull requests. After the 👀 reaction, the sign to look for is the `claude-pr-steward-watching` label. When the reaction shows up and the label doesn't follow, check that the command is at the start of a top-level comment. Hers was mid-sentence in a reply, so she should post a new top-level comment that begins with the command:

```
@claude steward
```

If the label still doesn't appear, she should go through the other reasons that PR Steward may not start, such as a draft pull request, a fork, or a setting that keeps it off.